**Q: First time using Claude prompt caching. Every call from my support tool sends the same huge set of instructions. What does the JSON look like to reuse it?**

Send `system` as an array of text blocks and put a breakpoint, which is a `cache_control` marker, on the last one:

```json
"system": [
  {"type": "text", "text": "<large shared prompt>", "cache_control": {"type": "ephemeral"}}
]
```

That is the Claude API pattern for a large system prompt shared across many requests. If your request also defines tools, they render before the system prompt, so this one marker caches tools and system together. Keep both byte-identical between calls: caching is a prefix match, and a difference anywhere before the marker invalidates it.